**Q: A colleague told me Claude's app directory started in mid-2025 and had passed a couple hundred integrations by spring 2026. Is she right?**

Yes, she has it right. The Claude directory launched in July 2025, and Anthropic's announcement of April 23, 2026 said it had grown to over 200 connectors. Connectors are the integrations she means: each one gives Claude access to an outside service on the user's behalf. According to Anthropic, those 200-plus connectors spanned popular apps for design, finance, productivity and health. The figure is Anthropic's count as of that April 2026 date.